The metrics-review skill in Anthropic's product-management plugin says a good product dashboard answers "How is the product doing?" at a glance. Its first design principle is to start with the question, not the data: work out which decisions the dashboard supports and design backwards from them. Its second is a hierarchy of information, in which the most important metric is the most visually prominent. The North Star metric goes at the top, L1 health indicators come next, and L2 diagnostic metrics are available on drill-down.